# Division of labor: what Claude Managed Agents does and what stays with you

Several Claude Managed Agents features from December 9, 2026 split the work between the service and your side. The table shows where the line fell.

| Feature | Handled for you | Left to you |
|---|---|---|
| Custom tool policy `auto` | The server checks each call | Run only the allowed calls |
| Custom tool policy `always_ask` | Nothing is approved on your behalf | Approve each call, and run only the allowed ones |
| Async tools (beta) | The agent keeps working and responds to your messages while its tool calls run | Enable them at session creation and adapt how your client answers tool calls |
| Pausing (self-hosted) | One request interrupts the agent's running sessions and refuses new work | Unpause the agent, and allow for some work continuing during the pause |
| Workload authorization grants (self-hosted, beta) | Your server can get an OAuth access token for each agent | You no longer have to supply that token |

**Enabling async tools.** The session's create request sets this field:

```json
"async_tools": {"type": "enabled"}
```

Async tools also launched on the Messages API that day. This session setting belongs to Managed Agents, where the feature was in beta.

**Tools with no policy.** API responses began to report `always_allow` for them. Anyone who manages agents with the `ant` CLI needed to update it before running `ant apply` again.

**What the grants are for.** They are part of agent identity, and they let self-hosted agents call MCP servers that an authorization server protects.